The Coursera connector's listing in the Claude marketplace makes two claims about practice. Users can "bridge theory to practice in a safe environment," it says, and they can receive structured feedback meant to accelerate skill mastery. Both happen without leaving the chat, according to the listing, so the practice and the feedback take place in the same Claude conversation.